**Got real numbers showing that hidden thinking carries into the next request's input?**

Here is one example on Claude Opus 5.5, a model that keeps thinking from earlier turns:

| Measure | Tokens |
| --- | --- |
| First request, input | 64 |
| First request, output | 505 |
| Hidden thinking within that output | 163 |
| Follow-up request, input | 583 |

The first request's input and output add up to 569 tokens with the thinking included, and only 406 without it. The follow-up's 583 input tokens are in line with the larger figure. A kept thinking block counts at the length of the full thinking on the Claude API, even when its `thinking` text is empty.